**What happens right after Create**

Oluwaseun, an IT lead at a furniture retailer, is adding the company's GitHub plugin repository in claude.ai **Organization settings**. On his first try the dialog refused with a message about an app. On the second, a new page opened with no sync time on it, and he wondered whether something had broken again.

Organization plugin sync describes both outcomes. If the dialog says **The Claude GitHub App is not installed on** the repository, the app that reads github.com repositories lacks access. The remedy is to grant the Claude GitHub App access to that repository on GitHub and try again.

When **Create** goes through, the page for the marketplace (the synced repository of plugins) opens. Its **Last synced** field reads **Syncing...** until the first sync finishes, so what Oluwaseun saw the second time was the first sync still in progress.